Claude Desktop's `main.log` records each failed attempt to connect to web search on the Claude for Government host, including any block page the network returned. That makes it the place to look when a firewall or secure web gateway is blocking the connection. Ask the network team to allow this traffic to the Claude for Government host for the affected users. Afterward, the user selects **Connect** next to **Web Search** or restarts the app.